Saved plans, the files in which Terraform stores a plan to apply later, count as secrets in a project that uses the Anthropic Terraform provider (`anthropics/anthropic`). The same goes for any state or plan artifact that a CI job produces. State files on disk, which end in `.tfstate`, follow a stricter rule: they never go into a commit.